**Claude Code Remote Control: setup, location, and best use**

Remote Control lets you start or drive a Claude Code session from claude.ai/code or the Claude mobile app while Claude runs on your machine, in the CLI, Desktop, or VS Code. It is best for steering in-progress work from another device. Set it up by running either of these:

```
claude remote-control
```

```
/remote-control
```

It's available on Pro, Max, Ultra, Team, and Enterprise plans, and API keys are not supported. On Team and Enterprise, an Owner must first enable the Remote Control toggle in Claude Code admin settings.